Just before lunch, a trivia-quiz generator went live with a cheaper Claude API setup, and the founder wants a dollar figure by the end of the day. The developer searches the legacy usage and cost reports for it, but none of them contains today's dollars.

Same-day dollar amounts are read from `/analytics/cost`, and only once its `data_refreshed_at` covers both the morning period and the afternoon period being compared. Until then the dollar comparison has to wait.

Tokens offer a same-day alternative. If the company is a Console organization, the developer can read `usage_report/messages` with hourly buckets for both periods, starting and ending each one on an hour boundary. That shows how token use changed after the switch, though not the amount in dollars.